**Q: The server I'm adding is in the Anthropic Directory, yet Claude Code gave me a link to a custom connector form. Did I get the wrong server?**

Check whether `claude mcp add --web` printed `Claude Code couldn't check the claude.ai connector directory`. After that message the command keeps going, and the link it prints opens the custom connector form even when the MCP server is listed in the directory. Seeing the form in this case doesn't tell you whether the server is listed.

Before you add anything, review the name and the address on the form. When Claude Code does match an address to a verified listing, the step on claude.ai is to click Connect, and the connector takes the listing's name rather than the one you typed.